Dolores runs a small print shop and dreads Thursdays, when a stack of vendor bills has to be sorted into what gets paid now and what can wait. She uses Claude with Anthropic's Small Business plugin and wants to read the rules it follows for that decision before she trusts it with the pile.

Those rules are in the "Payment Run" reference file of the plugin's ap-processor skill, kept in the GitHub repository anthropics/knowledge-work-plugins at `small-business/skills/ap-processor/reference/payment_run.md`. A payment run is the batch of bills proposed for payment together. The file covers two things: how the skill proposes which vendor bills to pay, and the approval gate that comes before any payment. Its opening line sums this up as "Proposing what to pay, and the gate in front of it." The plugin states that it does not provide financial, tax, legal, or HR advice, so Dolores should review each proposal herself.